**`// @ts-expect-error` for undocumented fields**

The `// @ts-expect-error` comment serves both directions of a call in the Anthropic TypeScript SDK. On the request side, it goes above a parameter that isn't documented:

```typescript
client.messages.create({
  // ...
  // @ts-expect-error baz is not yet public
  baz: "undocumented option"
});
```

On the response side, the same comment is applied to the response object to access an undocumented property. Responses have an alternative as well, which is casting the object to the type you require.